**Called an MCP tool, got a task ID back instead of a result. What now?**

Start polling. In the MCP Tasks Extension proposal SEP-2663 (created 2026-04-27), that response is a `CreateTaskResult`, the handle a server returns when it runs a `tools/call` asynchronously. Once your client has it, send `tasks/get` with the `taskId` you received:

```json
{
  "jsonrpc": "2.0",
  "id": 3,
  "method": "tasks/get",
  "params": {
    "taskId": "786512e2-9e0d-44bd-8f29-789f320fe840"
  }
}
```

For as long as the task's status is `"working"`, each poll gets a regular task response containing the task ID, status, timestamps, `ttlMs` and `pollIntervalMs`. Over Streamable HTTP, the poll MUST also carry the task ID in the `Mcp-Name` header.